A skill delivered by a Model Context Protocol (MCP) server is instructional text that reaches a model, so it can carry a prompt injection. For that reason it counts as data rather than as a directive. The host application handles it as untrusted input, gives it no higher rank than the rest of the context, and covers it with the injection defenses applied to all other text from servers. Being connected lends the server's skills no authority, and only explicit user policy determines whether one loads. These MUST-level rules come from SEP-2640, the MCP Skills Extension (created 2026-04-23, status Final).